**How can I see who a member has shared their Plugin with?**

*I administer a Claude Enterprise organization and one of our engineers owns a Plugin. Is there an API call that tells me who it's been shared with?*

Yes. Call List Plugin Shares in the Claude Plugins API: `GET /v1/organizations/plugins/{plugin_id}/shares`. Put the Plugin's ID, which begins with `plugin_`, in the `plugin_id` path parameter.

The response lists the shares that the owner of a member-owned Plugin has given. A share can go to every member of the organization, to an RBAC Group, or to one member. Results come back with the most recently granted share first. The endpoint covers member-owned Plugins only, and the Plugins API is limited to Claude Enterprise organizations without HIPAA readiness enabled.